A CAM programmer once watched software report a toolpath as fine while it milled the wrong side of a raised feature. He asks whether an automated quote could make the same mistake and time it anyway.

The CAM path of the quote-build skill in the Claude for Manufacturing plugin guards against that. It generates toolpaths in Fusion, polls `isGenerating` and `hasToolpath`, and clears an existing toolpath before regenerating.

Then it verifies each toolpath by geometry (rule 7.4), reading the toolpath points and checking them against the operation's intent: outside the boss, inside the pocket, within the hole. The skill treats `isToolpathValid` as necessary but not sufficient, noting that a valid toolpath has cut the wrong region before. For each operation it records points read, points inside the intended region, and pass or fail. A failed operation is not timed.